A small bakery's owner wants the shop logo centered at the top of a price list that a script produces as a Word file. In the `docx` JavaScript library, pictures go in with `ImageRun`, and the resume-generator demo's `docx-js.md` tutorial (anthropics/claude-agent-sdk-demos) says its `type` parameter is required: png, jpg, jpeg, gif, bmp or svg.

```javascript
new Paragraph({
  alignment: AlignmentType.CENTER,
  children: [new ImageRun({
    type: "png",
    data: fs.readFileSync("image.png"),
    transformation: { width: 200, height: 150, rotation: 0 },
    altText: { title: "Logo", description: "Company logo", name: "Name" }
  })]
})
```

`data` holds the file's contents, and `transformation` sets width, height and rotation, with rotation measured in degrees. According to the tutorial, `altText` needs all three of its fields: `title`, `description` and `name`. Leaving out `type` is listed among the critical mistakes.